**Counting members with the Python SDK**

*To get a headcount for our Claude Enterprise organization, I was going to write my own loop that re-calls the Admin API every 20 members. Is that necessary in Python?*

It isn't. Iterating over the result makes the Python SDK request more pages by itself:

```python
import anthropic

client = anthropic.Anthropic()

users = client.organization.users.list(limit=20)

count = 0
for user in users:
    count += 1
print(count)
```

Here `limit=20` controls how many members arrive per page, and the loop still covers the whole organization. Members come back newest first, each with `id`, `email`, `name`, `role` and `added_at`. Set `ANTHROPIC_API_KEY` to an Enterprise Admin API key before running it; the `read:members` scope covers this call.